**What exactly is an Agent Skill, and does Anthropic offer ready-made ones? I need Claude to produce spreadsheets and slide decks.**

An Agent Skill is a package of task-specific instructions and files that Claude loads when it is relevant to the job at hand. Anthropic provides pre-built skills, including `pptx`, `xlsx`, `pdf` and `docx`, so `xlsx` and `pptx` match your two needs.

On the Claude Messages API, you choose skills by ID in the `container` parameter and include the code execution tool, since skills run through code execution in that container. A spreadsheet entry in the skills list looks like this:

```python
{"type": "anthropic", "skill_id": "xlsx", "version": "latest"}
```